**Where to control the places Claude works in Slack**

Admins decide where Claude Tag operates at three levels: one channel, one workspace, or the entire organization. The pages for these levels are under **Claude's access > Channels**, with organization-wide settings on the **Slack** page. Some organizations lack separate switches and version settings for each level and have just one on-or-off control, recognizable by the label **Respond in channels** instead of **Respond in all channels** on the **Slack** page's **General** tab. Claude Tag's term for each of the three levels is a scope.